# Changing an existing agent in Claude Managed Agents

Claude Managed Agents, a beta part of the Claude API, stores each agent as a resource with its own identifier. To modify an agent that already exists, a client calls Update Agent at `POST /v1/agents/{agent_id}`. The path segment `agent_id` is the unique identifier of the agent being changed, for example `agent_011CZkYpogX7uDKUyvBTophP`.

No body parameter of this endpoint is required. A configuration field that is absent from the body keeps its present value, so a request that contains only `system` leaves `name`, `model`, `tools`, `skills` and `metadata` as they were.

What happens to a field that is present depends on the field. Five of them are full replacements: `tools`, `mcp_servers`, `skills`, `multiagent` and `execution_identity`. Whatever the request carries for one of these becomes the whole new value, and nothing from the earlier value is merged in. The `metadata` field works differently, because it is a patch that changes individual keys.

A successful call answers with status 200 and a `BetaManagedAgentsAgent` object, which represents the agent. Its fields fall into three groups:

- **Identity:** `id`, `type` (with the value `"agent"`), `version`, `name` and `description`.
- **Configuration:** `system`, `model`, `tools`, `skills`, `mcp_servers`, `metadata`, `multiagent` and `execution_identity`.
- **Timestamps:** `created_at`, `updated_at` and `archived_at`, the last of which can be null.

The response therefore covers the agent as a whole, including fields that the request did not mention.